Lifecycle rules on a Google Cloud Storage bucket handle the deletion of Sealed Safety Data when that bucket serves as customer-owned storage for Enterprise Frontier Safeguards (EFS), a beta feature from Anthropic. Sealed Safety Data is prompts, responses, and model reasoning encrypted in Anthropic's format. The bucket's own rules delete each such object after it is 28 days old. They then remove it permanently at least a day later.